**Q: I started Claude Code with a different config folder on my Mac and it isn't picking up my usual login. Isn't the Keychain entry shared?**

No, the entry follows the config directory. When you set the `CLAUDE_CONFIG_DIR` environment variable, Claude Code keys its macOS Keychain entry to that directory, so a session launched with a different `CLAUDE_CONFIG_DIR` reads a different entry.

The variable moves file-based storage as well. Claude Code keeps `.credentials.json` under the directory you name instead of its default location. That includes the file macOS falls back to when the Keychain rejects a write, such as when it's locked in an SSH session.